**Entra ID token or KEY 1: two credentials for Microsoft Foundry**

An admin connecting Claude's Office add-ins straight to a Microsoft Foundry resource chooses between two credentials. One is the resource's API key, shown as KEY 1 under Keys and Endpoint for that Foundry resource in Azure Portal. The other is the Microsoft Entra ID token of each individual user, an option described as keyless. Either credential lets the add-in call the resource directly, on the Claude for M365 connection path named Foundry direct.